Every week, an account director at a design agency ends up with call transcripts, shared documents, support tickets and a full inbox, and he spends hours boiling them down into something he can act on. He would also like the results in a format he controls, not locked inside an app.

The Unpaid Intern plugin for Claude is aimed at this. According to its Claude marketplace listing, it takes four kinds of input (meeting transcripts, docs, tickets and email) and turns them into four kinds of output: a morning briefing, meeting prep, status updates, and follow-ups that carry owners and dates. The listing adds that all of this is kept "in plain files you own." For him, that means a promise made in a client call becomes a follow-up with a name and a date, stored in a file that belongs to him.